`GET /v1/environments/{environment_id}/work/stats` is the route for WorkQueueStats, part of the Claude Managed Agents beta. It applies to self-hosted environments, meaning environments with `type: "self_hosted"`, and it returns information about the environment's work queue: depth, pending and workers. The request authenticates with the `x-api-key` header. Like other Managed Agents calls, it also carries `anthropic-version` and the beta header.

```
GET /v1/environments/{environment_id}/work/stats
x-api-key: <key>
anthropic-version: 2026-10-21
anthropic-beta: managed-agents-2026-04-01
```